**Steps to convert a Claude Haiku 4.5 computer use agent to the Haiku 5.5 toolset?**

*Hi all! I figured it's a one-line rename of the tool type, but I'd love a sanity check before I ship.*

It takes more than the rename:

1. Drop the `computer-use-2025-01-24` beta header.
2. Replace the `computer_20250124` entry in `tools` with `{"type": "computer_toolset_20260801"}`.
3. Make the other request and agent-loop changes that apply when migrating from `computer_20251124` to the toolset.
4. Check zoom, which the toolset turns on by default. If your environment doesn't implement it, add:

```json
"configs": { "zoom": { "enabled": false } }
```

Step 3 is easy to miss, because it reaches into your agent loop and not just the request to Claude Haiku 5.5.